**Asking Claude to set a task's schedule**

Asking Claude in a local Claude Code Desktop session is an alternative to filling in the schedule on a form. Claude isn't bound by the once-per-hour limit that the form enforces, and it can also set a single run at a future time. Two requests show the range:

* "run the test suite every 30 minutes"
* "next Monday at 9am, summarize the pull requests merged since Friday."